Which models avoid platform gaps for keeping thinking valid after the API compacts a conversation? The compaction and preserved thinking beta appears on Amazon Bedrock, Claude Platform on AWS, both Microsoft Foundry hosting options (Azure and Anthropic), Claude Models on Google Cloud (Google managed) and the Claude API, but the model lists differ. Intersecting all of them leaves three models present everywhere: Claude Opus 5.5, Claude Sonnet 5.5 and Claude Haiku 5.5.